`ExtendedKeyUsage` is conditional on a server certificate that you issue for a Claude Enterprise MCP tunnel: if the extension is present, it must include `serverAuth`. `AuthorityKeyIdentifier` has no such condition. It must be present, and it must match the `SubjectKeyIdentifier` of the certificate authority (CA). Both rules apply only when you issue the server certificate yourself.